**Listing external keys with AWS credentials**

A caller who holds AWS credentials and a workspace ID can list an organization's external key configs with a SigV4-signed curl request. Five environment variables feed the command: `AWS_REGION`, `AWS_ACCESS_KEY_ID`, `AWS_SECRET_ACCESS_KEY`, `AWS_SESSION_TOKEN` and `ANTHROPIC_AWS_WORKSPACE_ID`. The region appears in both the host name and the signing string.

```bash
curl https://aws-external-anthropic.$AWS_REGION.api.aws/v1/organizations/external_keys \
    -H 'anthropic-version: 2026-10-21' \
    --aws-sigv4 "aws:amz:$AWS_REGION:aws-external-anthropic" \
    --user "$AWS_ACCESS_KEY_ID:$AWS_SECRET_ACCESS_KEY" \
    -H "x-amz-security-token: $AWS_SESSION_TOKEN" \
    -H "anthropic-workspace-id: $ANTHROPIC_AWS_WORKSPACE_ID"
```

This is the form that List External Keys takes on Claude Platform on AWS.